Someone who wants direct control of a browser, working with Playwright, Puppeteer, or Selenium, can get a headless browser session that runs in the cloud and exposes CDP access for those tools. Opening such a session is one of the features described in the Claude marketplace listing for the TinyFish plugin, alongside its search, fetch and web agent tools.